At an airline, staff sign-in names look like badge numbers rather than mailboxes. After a Claude rollout, the directory administrator notices seats created under those numbers, and crew schedulers cannot reach them.

In Microsoft Entra ID, `userPrincipalName` is the default SCIM `userName` mapping, and it may be in employee-ID format instead of a real email. Claude matches single sign-on (SSO) logins to provisioned seats by exact email string, so she should switch SCIM to use the `mail` attribute.

A common mistake is updating the SCIM mapping without checking the SSO claim, or the reverse; both must be updated so that they match. SCIM is under Enterprise applications → Provisioning. SSO claims are under Single sign-on → Attributes & Claims, or App registrations → Token configuration. Restart provisioning is required after the mapping change. This applies to Claude Enterprise plans and Console organizations using SCIM provisioning, not Team plans.